**Excluded paths the srt sandbox account can still read**

On Windows, the sandbox account of Anthropic Sandbox Runtime (srt, Windows support in alpha) can open any path whose own access list admits it, whatever the directories above say. An excluded path that admits the account and cannot receive srt's deny therefore stays readable, and leaving its parents ungranted would close nothing. Only the owner or an administrator can close it. Sessions still start, and the srt README tells callers to display the `profile_exclusion_unprotected` warning from `SandboxManager.getWindowsProfileReadWarnings()`, which lists the paths. The profile grant labels these exclusions `unprotected`.